**Troubleshooting Helm installs of self-hosted Claude Managed Agents on Kubernetes**

These entries cover the Helm charts `cma-server` and `cma-sandboxes` from the self-hosted Claude Managed Agents release archive.

**The first `helm install` failed. Can I run it again?**
Not straight away. Run `helm uninstall` for the failed release, and then repeat the install. For the server, the release is named `cma-server` and is installed like this:

```bash
helm install cma-server kubernetes/server/chart --namespace cma-server -f cma-server-values.yaml --wait
```

**How do I know the server created its environment?**
The install should create an environment called `default` and write its key to the Secret `cma-environment`. That Secret is in the sandboxes' namespace `cma`, not in `cma-server`. Read the job's log:

```bash
kubectl -n cma-server logs job/cma-server-environment-default
```

Expect one line whose start is `filled Secret cma/cma-environment`.

**The install succeeded, but `helm upgrade` is refused.**
Look for a top-level `release` line in `cma-server-values.yaml`. A server installed without it works, yet the chart rejects any upgrade afterward, even a settings-only change. When writing the file for an install, include the line and give it the version that tags your images:

```yaml
release: 1.2.3
```

**Sandboxes can contact the cluster's API endpoint.**
This happens when sandboxes have public internet access, since a cluster's API endpoint normally has a public address. The `cma-sandboxes` values block it once the address is listed under `egress.clusterCIDRs`. For a Google Kubernetes Engine cluster, find the address by running `gcloud container clusters describe my-cluster --format 'value(endpoint)'` with your cluster's name.